The outreach-composer skill, which writes prospect emails and follow-up sequences as part of Anthropic's Small Business plugin, has a length rule for the opening message of a sequence: it must stay under 120 words. The skill's stated reason concerns the recipients. Small business owners in this segment sell to people who read on their phone between jobs.